**Making sure tomorrow's sessions start with a valid web configuration**

One repaired session says nothing about the next one. If a web tool setting that the API once accepted, such as an `allowed_domains` entry on `web_fetch`, has turned invalid in Claude Managed Agents (beta), correcting it through the session's tools lets that particular session continue after a new `user.message`. New sessions need the corrected configuration from the start, and the step that provides it is updating the agent as well.